Which test case scored poorly, and what prompt did it use? A user who built an eval for their Claude app with the `claude-api` skill's `/claude-api build-eval` command will generally not find a case-by-case listing in the chat, which carries a one-line headline and, when there is a reason to check them first, one or two flagged cases. The individual cases, prompts and per-case scores are in `report.html`, whose path Claude provides.